# The legal-builder-hub cold-start interview

Anthropic's GitHub repository anthropics/claude-for-legal contains a plugin called legal-builder-hub, which helps users find and install community legal skills. Its `cold-start-interview` skill is a practice-profile interview: it asks what kind of lawyer the user is, recommends a starter pack of community skills, and installs the ones chosen. The skill's description says it "IS the cold start for the whole ecosystem."

The skill calls the plugin "the app store" and calls the interview the onboarding recommendation engine. It also sets itself apart from the other cold-starts by its length. This one is short: "Five questions, a recommendation, done."

The workflow that the skill gives Claude opens with Part 0, which establishes the user's role and checks which integrations are available. The five questions follow, covering practice type, industry, team and tooling comfort. Claude matches the resulting profile against the skills in the registries and proposes a starter pack. Before installing, it shows the SKILL.md summary of each recommended skill, and the user picks. Claude then installs the picked skills.

The results are recorded in a configuration file, and Claude creates any missing parent directories on the way to it:

```
~/.claude/plugins/config/claude-for-legal/legal-builder-hub/CLAUDE.md
```

That file holds a `## Who's using this` section, an `## Available integrations` section, the practice profile and the list of installed skills. Its section scaffold comes from the template at `${CLAUDE_PLUGIN_ROOT}/CLAUDE.md`.